**Q: We use Notion and Confluence, with no Google Drive, Microsoft 365 or Box. My understanding is that Brand Voice's discover-brand skill still runs but flags it. Correct?**

Yes. When none of Google Drive, Microsoft 365 or Box is connected, the discover-brand skill tells Claude to warn the user and then proceed. The warning calls Google Drive, SharePoint and Box the primary file storage platforms, says brand documents frequently live on them, and cautions that results may have significant gaps. It also suggests connecting Google Drive or SharePoint. Notion and Confluence both count as document platforms in the skill, so your setup avoids the stricter rule that stops discovery when no document platform is connected.